# Worked example: reading two period rows for one member

An administrator of a Claude Enterprise organization calls the Claude API's List Effective Spend Limits endpoint, `GET /v1/organizations/spend_limits/effective`. (Claude Console organizations cannot use it.) The request sets `period[]` to `daily` and `monthly`. A third value, `weekly`, exists, and up to three may be given. Without `period[]`, every period that the member resolves a limit for would be reported.

Suppose two rows come back for one member, trimmed here to the relevant fields:

```json
[
  {"period": "monthly", "amount": null, "currency": "USD",
   "period_to_date_spend": "0", "auto_raise": null},
  {"period": "daily", "amount": "50000", "currency": "USD",
   "period_to_date_spend": "12050.5",
   "auto_raise": {
     "expires_at": "2019-12-27T18:11:19.117Z",
     "reverts_to": {"type": "inherited"}
   }}
]
```

The monthly row has a `null` amount, so nothing caps this member monthly. That finding covers the monthly period alone; each period is resolved on its own, and the daily row shows a cap of 50000 cents.

Daily spend is 12050.5 cents. The half cent is normal, as metered usage is left unrounded and can run to three decimal places. The monthly `"0"` deserves doubt, because the field also reads `"0"` whenever the spend reading is temporarily unavailable.

The daily limit carries an automatic raise. Its `expires_at`, in RFC 3339 format, marks the start of the limit's next period. Even once that time is behind us, the row can still show the raised amount until Anthropic performs the revert.

`reverts_to` has type `inherited`, meaning that no per-user daily limit existed before the raise. Reverting removes this one and lets any inherited limit apply again. Had the type been `amount`, the member's previous per-user limit would be restored to the `amount` given there.